The `deployment.*` webhook types in Claude Managed Agents follow a scheduled deployment through its life. In addition to `deployment.paused`, there are five:

- `deployment.created`: the scheduled deployment was created.
- `deployment.updated`: its properties changed, for example the schedule was edited.
- `deployment.unpaused`: it was unpaused and the schedule resumes.
- `deployment.archived`: it was archived, directly or as a result of agent archival or deletion.
- `deployment.deleted`: it was permanently deleted.